**Decision guide: finding and using a Jira Cloud user**

In the Jira Cloud REST API, as described by the `jira-api` skill in Anthropic's claude-tag-plugins repository, a user is identified by `accountId` everywhere. Email is unreliable for this purpose, because Jira Cloud conceals addresses that users have not made public, and `emailAddress` may be missing. The choice of lookup depends on what is known and what is needed.

- **To see who is authenticated**, or to run a sanity check, call `GET /rest/api/3/myself`.
- **With an `accountId` in hand**, call `GET /rest/api/3/user`.
- **With a name or email to match**, call `GET /rest/api/3/user/search` using `query` and `maxResults`.
- **For everyone**, page through `GET /rest/api/3/users/search` with `startAt` and `maxResults`.
- **For assignable users in one project or on one issue**, call `GET /rest/api/3/user/assignable/search` with `query` and `project` or `issueKey`.
- **For assignable users across projects**, call `GET /rest/api/3/user/assignable/multiProjectSearch` with `query` and `projectKeys`.
- **For @-mention typeahead**, call `GET /rest/api/3/user/picker` with `query`.
- **For users and groups together**, call `GET /rest/api/3/groupuserpicker` with `query`.

How the identifier is then passed varies by endpoint. Assignment through `PUT /rest/api/3/issue/{keyOrId}/assignee` wraps it in an object, and two special values exist:

```
{"accountId":"..."}    assign this user
{"accountId":null}     unassign
{"accountId":"-1"}     assign automatically
```

Watchers, at `/rest/api/3/issue/{keyOrId}/watchers`, are read with GET. Adding one is a POST whose whole body is the `accountId` as a bare JSON string. Removing one is a bodiless DELETE with `?accountId=...` in the query.